Asking for a different review format is outside what a repository's review instructions can do in Claude Code's Code Review. What they can alter is the content: which issues a review finds on a pull request and which it reports. Those instructions are written in freeform Markdown in a file named `REVIEW.md`, with examples such as a cap on nits or a list of required checks.